**Why a Claude Code PATH line in `~/.bashrc` is ignored on macOS**

Bash launched by macOS Terminal runs as a login shell, which skips `~/.bashrc`. Of `~/.bash_profile`, `~/.bash_login`, and `~/.profile`, it loads just one: the first in that order that exists. The line that makes Claude Code's `claude` command findable has to go in the file Bash reads:

```bash
export PATH="$HOME/.local/bin:$PATH"
```

Where `~/.bash_profile` is absent and `~/.bash_login` or `~/.profile` is present, add the line to that file rather than making a new one. Otherwise its home is `~/.bash_profile`.